**Which tools does the Bigin connector expose to Claude?**

Four. A tool is a named operation that a connector makes available for Claude to call, and the Claude marketplace listing for Bigin by Zoho CRM names these:

```
ZohoMCP_executeTool
ZohoMCP_getFeatures
ZohoMCP_getSchema
ZohoMCP_listTools
```

All four names begin with the prefix `ZohoMCP_`. None of them is named after a particular sales object such as a contact or a deal, although the listing says that the connector can help manage contacts, companies, deals and pipelines. The listing gives the tool names only, without parameters or a description of each one.